**What comes back after adding a service account to a workspace**

A successful `POST /v1/organizations/service_accounts/{service_account_id}/workspaces` returns a record of the membership. It identifies the account in `service_account_id` (`svac_...`) and the workspace in `workspace_id` (`wrkspc_...`), states the role in `workspace_role`, names the creator in `created_by_actor_id`, and includes an `implicit` flag. The `type` field reads `"service_account_workspace_member"`. In the beta Claude API, this return value of Add Workspace To Service Account is a `BetaServiceAccountWorkspaceMember` object.